# Reference card: imports, signatures and return values for computer toolset methods

**Covers:** subclasses of `BetaAbstractComputerToolset20260801`, the beta class in the Claude Python and TypeScript SDKs that links the computer use tool to a desktop you supply. Such a subclass is called a driver.

## Import locations

| Names | TypeScript module |
| --- | --- |
| `BetaAbstractComputerToolset20260801`, `ToolError`, `BetaComputerToolsetOptions`, `BetaToolsetCallContext`, `BetaScreenshotResult`, `BetaComputerCursorPositionResult` | `@anthropic-ai/sdk/helpers/beta/toolsets` |
| `BetaComputerScreenshotInput`, `BetaComputerCursorPositionInput`, `BetaComputerLeftClickInput`, `BetaComputerKeyInput`, `BetaComputerTypeInput` | `@anthropic-ai/sdk/resources/beta` |

Python places the input types in `anthropic.types.beta` and `ToolError` in `anthropic.tools`.

## Method names in TypeScript

Each tool is a class method named after it, such as `cursor_position` or `left_click`. The `type` tool breaks the pattern and is written `type_`. Declare methods, for example `protected override async key(...)`, and never arrow-function fields.

## Tools with no input fields

`screenshot`, `cursor_position`, `left_mouse_down` and `left_mouse_up` carry no input fields. An input type exists for each of them anyway, so the second parameter stays in the signature.

## What TypeScript methods resolve to

| Method | Resolves to |
| --- | --- |
| `screenshot` | `{ data, mediaType: "image/png" }`, with `data` in base64 |
| `cursor_position` | `{ x, y }`, typed `BetaComputerCursorPositionResult` |
| `left_click` | nothing, and Claude reads "Clicked." |

## Two samples

Here `this.display` is your own wrapper around the desktop.

```typescript
protected override async screenshot(
  ctx: BetaToolsetCallContext,
  input: BetaComputerScreenshotInput
): Promise<BetaScreenshotResult> {
  return { data: await this.display.pngBase64(), mediaType: "image/png" };
}

protected override async key(
  ctx: BetaToolsetCallContext,
  input: BetaComputerKeyInput
): Promise<void> {
  await this.display.press(input.text, input.repeat ?? 1);
}
```

The expression `input.repeat ?? 1` presses the key a single time when the call carries no count. A driver that implements `key` needs a `confirm` callback unless `configs` turns that tool off.